**Q: I want to write a personal Claude Code mod that tweaks commit attribution and skill text. We're on a Team plan. Will those hooks work?**

By default they won't if the built-in guard (`sec-default@builtin`) loads, as it does on Team or Enterprise `/login` credentials and on machines with managed settings or `managed-mcp.json`. The events on which it passes over a user's mod's hooks include:

- `skill.prompt`: a skill's text as it's expanded for Claude
- `attribution.text`: commit or pull request attribution text
- `session.compact`: a compaction of the conversation
- `settings.read`: a read of settings, such as a mod's `$.settings.read` call
- `telemetry.log`: a record bound for an OpenTelemetry collector, in v2.1.328 or later

A mod (a plugin that runs code inside Claude Code) that counts as your organization's own does run hooks on these events.